Notes left by a data-pipeline repair agent at a wind-farm operator disappear between runs unless a homemade script copies a folder out of the container and back in. The agent executes on the operator's own infrastructure, and the copy script sometimes misses the last edits.

Memory stores in Claude Managed Agents fit this case. On August 19, 2026, sessions that run in a self-hosted sandbox became able to attach them. The Python, TypeScript, and Go SDK workers do the copying: a worker downloads each attached store into the sandbox at its `mount_path` and syncs the agent's changes back to the store.

The operator attaches a memory store to the session, runs one of those three SDK workers, and has the agent keep its notes under the store's `mount_path`. The homemade script is then unnecessary.